**Troubleshooting: results of the HTTPS check for Claude Desktop's older-servers notice**

*Applies to:* Claude for Government and Claude Desktop on third-party (3P), where `curl`, `git`, and similar commands run by Claude in chats and tasks will stop connecting to servers limited to older encryption.

*The check* runs in Bash with OpenSSL 3 or later. Substitute your own host and port, and add an option such as `-proxy proxy.example.com:8080` after `s_client` if users connect through a proxy.

```bash
openssl s_client -connect git.example.com:443 \
  -cipher ECDHE+AESGCM -groups P-256:P-384:P-521 \
  </dev/null 2>&1 | grep -E 'Cipher is|sigalg'
```

Read the symptoms from the top, stop at the first match, and run the check again after each fix.

**Symptom 1: nothing is printed.** Either the check didn't run or it didn't reach the server. Run it without `| grep` and what follows, and the error becomes visible.

**Symptom 2: `Cipher is (NONE)`.** Start by confirming that the port is correct and that neither a firewall nor a proxy is blocking the connection. Then enable ECDHE cipher suites that use AES-GCM, along with the P-384 curve. Leave the server's existing cipher suites enabled. A certificate that has a DSA key must be replaced with an ECDSA or RSA certificate.

**Symptom 3: a `sigalg` value begins with `dsa` or `DSA`.** Obtain a certificate from a certificate authority that signs with ECDSA or RSA.

**Result 4: `Cipher is` followed by a cipher name.** The server can stay as it is. Because order matters, this result counts only when none of the earlier ones matched, so output with both a cipher name and a DSA `sigalg` belongs to symptom 3.